An application can go on receiving responses from a Claude model and still be on weaker footing than it could be. That is the position of a workload left on a deprecated model, meaning one that functions but that Anthropic has stopped recommending: it is likely to get lower reliability than an active model offers. The remedy is to shift the workload to a model whose status is Active, where support and reliability are highest.